On the maintenance calendar for a vineyard's irrigation-report agent, one yearly task is easy to miss. The agent's tools run on the vineyard's own workers, which connect to a self-hosted Claude Managed Agents server with an environment key.

That key came from `cma-server-admin bootstrap`, the admin CLI command that creates an environment and its key. The relevant output lines look like this:

```text
export ANTHROPIC_ENVIRONMENT_KEY='sk-ant-oat01-...'
# key id: 'etok_...'  expires: '...'
```

The command shows the key only once, and the key stops working after 365 days. When bootstrap runs, the developer stores three things in a secret manager: the key, its ID and its expiry. She then schedules a replacement ahead of that expiry date, following the documented procedure for replacing an environment key for your own workers.